**Q: I'm new to running studies. Our draft from the clinical-trial-protocol-skill is finished, and I know it calls for an FDA Pre-Submission meeting. What else does it say has to happen first?**

The clinical-trial-protocol-skill (anthropics/life-sciences on GitHub) lists six further requirements before a clinical study proceeds. A biostatistician must review the protocol and validate the sample size. An IRB (institutional review board) must review and approve it. Clinical experts and regulatory consultants need to be engaged. The protocol and the informed consent both need legal review. Site investigators must review the protocol and give input. Finally, the sponsor has to complete every item marked [TBD] in the protocol.